Sources is the final part of the drug competitive map template in the asset-comps skill, published in Anthropic's anthropics/life-sciences repository. It is a numbered list that holds two kinds of entry only: reference-list citations and licensed records. Anything already linked inline in the map's paragraphs or tables is not repeated there. If a map has no reference-list citations or licensed records to list, Sources is left out altogether.